An answer whose claims point to exact spots in your files is the last of three steps on the Claude API. Working backward, Claude can produce those pointers because the API has already chunked the material, splitting PDF and plain text content into sentences and keeping custom content blocks as supplied. The API does that processing after you, in the opening step, have included the documents in one of those three formats with the feature enabled. Supply, chunk, respond: together these stages make up the citations workflow.